Every failure in Dmitri's customer-list tool returns the same two words: "Something broke." The support staff who rely on it through an assistant have no idea what to try next, and he wants to write better messages without spilling how his system is built.

His tool lives on an MCP server, and the mcp-builder skill in the anthropics/skills repository addresses this in its best practices reference. Error messages should be helpful and specific and should suggest next steps. They should not expose internal implementation details. Resources should also be cleaned up properly on errors.

The reference's example message shows the style, stating the error and then a concrete action:

```typescript
text: `Error: ${error.message}. Try using filter='active_only' to reduce results.`
```

Dmitri rewrites each message to name the problem and a next step, leaves internals out, and makes sure that a failed call releases what it was using.